**Full platform list for structured outputs**

*We haven't chosen where to run Claude yet, and I don't want the choice to cost us schema-shaped JSON. Where is that feature offered, and at what maturity?*

The feature is called structured outputs: Claude's response follows a JSON schema sent with the request. Its status is stable on all seven of these platforms:

- Claude API
- Amazon Bedrock
- Amazon Bedrock (bedrock-runtime)
- Claude Platform on AWS
- Claude Models on Google Cloud (Anthropic managed)
- Claude Models on Google Cloud (Google managed)
- Microsoft Foundry

That covers Anthropic's own API, three options on AWS, both Google Cloud arrangements and Microsoft Foundry. Whichever you pick, pair it with a model that supports structured outputs, such as `claude-opus-5-6`.